Version promotion for Agent Skills is the step of moving a new version of a Skill into production, and it has two requirements in an enterprise. First, the full evaluation suite runs before the new version is promoted. Second, the update goes through a full security review, because every update counts as a new deployment. An earlier approval of the Skill does not replace the review of its next version.